**My upload worked, so why does the Messages request return 400?**

*I uploaded a file with the Claude Files API and got a `file_id` back. Using it in `/v1/messages` gives a 400, and I'm confused because the upload went through fine.*

Check two common causes. The first is a mismatch between the file's type and the content block that references it. Putting an image file in a `document` block, for instance, returns a 400 for invalid file type; images have their own `image` block.

The second is size relative to the context window. A file larger than the context window also produces a 400. A 500 MB plain text file fits the Files API's per-file limit, yet using it in a `/v1/messages` request fails because it exceeds the context window size.